**I heard Claude Sonnet 4 and Claude Opus 4 got higher rate limits back in summer 2025. We were on usage tier 2 and never filed a request. Did we miss out?**

You didn't miss anything. Anthropic increased Claude API rate limits for Claude Sonnet 4 on July 17, 2025, and for Claude Opus 4 a week later, on July 24, 2025. For customers with usage tier 1–4 rate limits, both increases applied to the account immediately, with no action needed. Tier 2 falls inside that range, so your account received the higher limits for each model on those dates without a request.